**I'm looping over plugins and fetching shares for each. Some return 404, some return an empty list. What's the difference?**

Ownership explains it. In the Claude Enterprise Plugins API, `GET /v1/organizations/plugins/{plugin_id}/shares` returns `404` for an organization-owned plugin, since shares exist only on member-owned plugins. A member-owned plugin that its owner has not shared returns an empty list.

Check the pagination field before concluding that a plugin is unshared. An empty page is the whole list only if its `next_page` is `null`. If the page is empty but `next_page` holds a value, keep paging. For the organization-owned plugins in your loop, read `GET /v1/organizations/plugins/{plugin_id}/installation_settings` to see who can use them.